**Does zero data retention apply to Agent Skills?**

No. Zero data retention (ZDR) arrangements don't cover Agent Skills, the feature that packages instructions, metadata, and optional resources such as scripts for Claude to use. The feature isn't ZDR-eligible, so having such an arrangement doesn't extend it to Skills. Anthropic's standard data retention policy applies in its place, and it governs two kinds of data. One is Skill definitions, meaning the Skills themselves. The other is execution data, which comes from running them. Expect both to be retained under that standard policy.